**What does the `<RoleDigest>` part of an EFS role name tell me?**

*Inherited two S3 buckets for Enterprise Frontier Safeguards. One has roles starting `anthropic-efs-` plus a digest, the other just `anthropic-efs-ingest`.*

On Claude Platform, that naming difference shows which bucket can take Transcripts and Safety Cases under customer-owned storage for EFS (in beta). Roles whose names begin with `anthropic-efs-<RoleDigest>-` mark a bucket that can receive them. Roles with fixed names, like `anthropic-efs-ingest`, mark one that can't.

If a workspace uses the fixed-name bucket and needs these files, change to a new bucket. On the workspace's Data retention page, pick that new bucket in two places: **Safety Case and Transcript storage** and **Sealed Safety Data storage**.